The scope of `/claude-api migrate`, which the `claude-api` Agent Skill uses to move code to a newer Claude model, comes from your prompt. It can be a directory or a set of named files:

```text
/claude-api migrate everything under src/ to the latest Claude Opus model
/claude-api migrate apps/api.py and apps/worker.py to the latest Claude Opus model
```

Name only the target model and the scope is unclear, so the skill edits nothing until you choose the entire working directory, a subdirectory, or a list of files. Messages API code and Managed Agents (beta) code get the same question.